A developer building a stock-lookup chatbot on the Claude API saves each test conversation as one long text blob and cannot tell where a tool ran. The eval workflow started with `/claude-api build-eval` has a fixed format for this. Each test case gets a trace file, `traces/<id>_rep<k>.json`, holding the full conversation as a JSON list of turns, where `<id>` identifies the case and `<k>` is the repetition number.

```json
[
  {"role": "system", "content": "You are a helpful trading assistant."},
  {"role": "user", "content": "What's AAPL trading at?"},
  {"role": "tool_call", "name": "get_quote",
   "content": "{\n  \"symbol\": \"AAPL\"\n}",
   "thinking": "Need the current price."},
  {"role": "tool_result", "content": "{\"price\": 187.42}"},
  {"role": "assistant", "content": "AAPL is trading at $187.42."}
]
```

The eval runner writes one such file per case and repetition. The eval report uses it for click-through from a score to the transcript behind it.